# Worked example: paging through the newest session

A developer wants to read the most recent session of a project in pages of 20 messages and flag any message that a subagent produced. The tools are `listSessions()` and `getSessionMessages()` from the TypeScript Agent SDK (`@anthropic-ai/claude-agent-sdk`).

Finding the newest session takes one call. `listSessions()` orders its results by `lastModified` descending, which puts the newest session at the front of the array. A `limit` of 1 returns only that session, and a `limit` of 10 would return the project's 10 most recent. The code confirms that `latest` exists before using it.

```typescript
import { listSessions, getSessionMessages } from "@anthropic-ai/claude-agent-sdk";

const [latest] = await listSessions({ dir: "/path/to/project", limit: 1 });

if (latest) {
  const pageOne = await getSessionMessages(latest.sessionId, {
    dir: "/path/to/project",
    limit: 20
  });

  const pageTwo = await getSessionMessages(latest.sessionId, {
    dir: "/path/to/project",
    limit: 20,
    offset: 20
  });

  for (const msg of [...pageOne, ...pageTwo]) {
    console.log(`[${msg.type}] ${msg.uuid} ${msg.parent_tool_use_id ?? ""}`);
  }
}
```

Three options shape the two reads. `dir` tells the function which project directory holds the session, and dropping it makes the function search all projects. `limit` is the largest number of messages that one call returns. `offset` counts messages to skip from the start, so `offset: 20` begins the second page after the first 20.

The last value printed on each line is `parent_tool_use_id`. On a subagent message, it's the `tool_use_id` of the `Agent` or `Skill` tool call that started the subagent. Main-session messages carry `null` there, as do messages in older sessions, and those lines end after the `uuid`.